Nobody has to sit and wait after handing Claude a big job in a thread. When the request is something like a bug fix or a document draft, an acknowledgment arrives immediately, frequently as a quick reaction, and the work continues in the background with progress visible along the way. Most questions take far less time and come back within a few seconds. Both response patterns belong to Claude Tag.